**Existing workspace or new one? We have Legacy Zero Data Retention and want our own Cloud Storage bucket.**

It depends on how you set it up. Through the Admin API, attaching your activated bucket to a workspace on Legacy Zero Data Retention (ZDR) moves that workspace to Enterprise Frontier Safeguards (EFS, in beta). If the request fails with a `message` saying the workspace can't move to your own storage, create a workspace with the bucket already attached.

In the Claude Console on Claude Models on Google Cloud (Anthropic managed), a Legacy ZDR organization uses a new workspace. Select the **Enterprise Frontier Safeguards** card and your bucket while creating it. On that platform, talk to your Anthropic account team first, because Sealed Safety Data might go to Anthropic-managed storage at first.